Sometimes no model answers a streamed Claude API request, even though the API can retry a refused request on another model in the same call. Server-side fallback, the beta feature enabled with `server-side-fallback-2026-07-01`, does not rule out that outcome. Text may have appeared on screen by then, and the app should throw it away. This differs from a mid-stream handover, where earlier text is kept because the fallback model continues from it. The signal for discarding is the stop reason `refusal`, which the Python SDK reports in `event.delta.stop_reason` on `message_delta`.